# Questions and answers: model settings and a fixed prompt in commerce-agents

*Which model handles the conversation in the reference agents of Anthropic's `anthropics/commerce-agents` repository?*

The one named in `model`. That field belongs to `BaseAgentConfig` in `commerce_common/config.py` and runs the turn loop, in which the model reads the cached prompt, calls tools, and ends with text plus presentation calls.

*What is `memory_model` for?*

It is the other model field on `BaseAgentConfig`, and it runs the extraction that takes place after a turn.

*How do model settings reach the Agent SDK and hosted versions of an agent?*

The SDK runtimes take `config.model` and `thinking_effort` and copy them into the options. The hosted manifests use their own keys, `model.id` and `model.effort`.

*Which values should a deployment pick?*

The commerce-architecture skill of the commerce-builder Claude Code plugin leaves the choice to the builder and says to make it with your own evals.

*Can the tool list or the system prompt be tailored to each request?*

No. The same skill lists varying `tools[]` or the static prompt by request among the things not to do, and it points to the commerce-prompt-caching skill for this rule. The handling of unfinished integrations follows the same line: a system that is not wired yet is a method that fails while its tool stays registered, so prompt bytes do not change.